The head of legal operations at a software company has a familiar complaint from her attorneys: too many hours go to reading through routine agreements for the first time, and too few are left for the decisions that need legal judgment. She asks where an AI tool would sit in their process.

Anthropic's page for its on-demand webinar "Claude for Legal teams" gives one answer. It places Claude Cowork at the first-pass review, the initial read through a document. The stated reason, in Anthropic's words, is "so your team's time goes to the calls that actually need a lawyer." Under that division of work, Cowork handles the opening review and the attorneys spend their hours on those calls. Where Cowork fits in a legal workflow is one of three things the webinar lists for viewers to learn, alongside a hands-on demo and answers on rollout.